**Q: Were `/cost` and `/stats` removed from Claude Code? A teammate says everything is under `/usage` now.**

Your teammate is right about the merge, but the old commands still respond. Claude Code 2.1.118, released April 23, 2026, merged `/cost` and `/stats` into `/usage`. Both remained as typing shortcuts: entering `/cost` or `/stats` opens the relevant tab of `/usage`.

You can keep typing the commands you are used to and land on the matching tab, or start from `/usage` itself. If `/cost` and `/stats` still act as separate commands for you, run `claude --version` to see whether your installation is older than 2.1.118.